A withdrawn slogan appeared on a highway billboard for an hour. The sign company's Claude agent had proposed it, the client interrupted the session to stop it, and an account manager, unaware, clicked approve moments later. The backend saw a success status and published.

In Claude Managed Agents, publishing is a custom tool that the backend runs after sending a `user.tool_confirmation`. HTTP 200 on that confirmation does not show that the call is still open. When an interrupt closes a call during approval, the confirmation still returns 200, but the server never echoes it on the event stream.

A client that real users depend on should therefore send its `allow`, watch the stream, and run the tool only once the server echoes that `allow`. The echo can wait for the turn's earlier calls, so those get answered in the meantime.